If an action in Claude Code must be stopped no matter what Claude decides, a written instruction is the wrong tool. Text in a CLAUDE.md file or in auto memory, Claude's self-written notes, reaches Claude as context and isn't enforced like configuration. Making it short and precise improves how consistently it is followed, but it remains guidance. The mechanism that blocks the action independently of Claude's decision is a PreToolUse hook.